What a Claude skill is called and when it should be used are both stated in the opening lines of its SKILL.md instruction file, above the instructions themselves. One `---` line opens this block and a second one closes it.

```markdown
---
name: day-planner
description: Use this when I ask you to plan my day.
---

# Day planner
```

In this invented example, the label day-planner goes in the field `name`, and the sentence about when to use the skill goes in the field `description`.